`/explore-data` is one of the skills in the Data plugin for Claude Cowork. Its job is table profiling: it examines a table and summarizes what is in it. That differs from the plugin's `/write-query` skill, which reads the warehouse model, writes SQL and answers a business question. The output of `/explore-data` is a description of a table's contents.